Using `input_examples`, the sample inputs that show Claude how to call a tool, takes neither a beta header nor the beta namespace. It is an ordinary field on a regular entry in the `tools` array of a Claude API request. Its reach is limited by tool type, though. User-defined tools and Anthropic-defined client tools accept it, whereas server tools, the computer use toolset and the browser use toolset do not.

```json
{
  "name": "get_weather",
  "description": "Get the current weather for a location",
  "input_schema": {
    "type": "object",
    "properties": {"location": {"type": "string"}},
    "required": ["location"]
  },
  "input_examples": [{"location": "New York, NY"}]
}
```